Claude Motion, in beta on Team and Enterprise plans, can be started from a chat in two ways. The first is to ask Claude for an animation in any chat, with a prompt like "Turn this quarterly report into a 30-second explainer for our all-hands." The second is to select "Output" in the message box and choose "Motion."